**Firing the next turn early to save latency**

*I get the message ID in the very first streaming event. To shave time off my agent loop, could I send the follow-up request on the Claude message thread right then, while text is still arriving?*

Hold it until the stream finishes. Message threads (beta, header `message-threads-2026-08-12`) work with streaming, and the response `id` does arrive in the `message_start` event. It should go into a continue request only after you have received `message_stop`. A continue request sent before that can return a 404 error. Save the `id` when `message_start` arrives, keep reading events, and once `message_stop` comes, send the new messages with this field:

```json
"thread": {"type": "continue", "previous_message_id": "<previous id>"}
```